**If I hook Campaign Monitor up to Claude, can it tell me how my old emails did, or only the latest one?**

It covers any campaign you have sent, not just the most recent. The Campaign Monitor plugin for Claude reports opens, clicks, bounces and unsubscribes for a sent campaign. It also brings back the content that went out and a screenshot of the campaign, so the numbers can be read next to the email itself. You can ask about several at once with a request such as "Summarise my last four campaigns and tell me what's working."